**Surely the `memory` tool means Anthropic is storing Claude's notes, so it can't be ZDR eligible?**

The storage is on your side. The Claude API memory tool (`memory` on `/v1/messages`) uses client-side memory storage, and you control how long that data is retained. It is eligible for zero data retention (ZDR), under both Legacy ZDR and the beta Enterprise Frontier Safeguards arrangement (EFS ZDR), and it is eligible for HIPAA readiness.

Two other client-side tools share that status. The bash tool (`bash`) and the text editor tool (`text_editor`) run in your environment, and each is eligible for both ZDR and HIPAA readiness. Don't confuse `bash` with the `code_execution` tool, which is eligible for neither arrangement.